**Our support chatbot gets slower to start replying as conversations grow. Has Claude's Messages API shipped anything for that?**

Look at message threads. Anthropic launched them in beta on the Messages API on November 2, 2026, for long conversations and agent loops. The announced benefits were smaller requests and a lower time to first token, which is the wait before output begins. The API kept the conversation on the server, so later requests carried only the new messages.

The feature needed the `message-threads-2026-08-12` beta header. It was available on the Claude API, Claude Platform on AWS, Claude Models on Google Cloud (Anthropic managed), and Claude in Microsoft Foundry. A thread expired 5 minutes after its last request, which matters when chat users pause between replies.